**Q: A coworker said the plugin we use in Claude Cowork "has subagents in it." What does that mean?**

A subagent is a helper built for one purpose. When a skill (a playbook for a task) runs, it can spin up a subagent to take on a single part of the work, and the subagent handles that part in its own context. A workflow with a research step might use a research subagent, while a drafting step might go to a drafting subagent. Your coworker's plugin includes them because a Claude Cowork plugin packages several skills along with the things those skills depend on, namely connectors and subagents.